Fourteen days from subscribing was the period in which EU/EEA users could withdraw from the contract, with no reason required. That right came with a condition: starting the free trial and accessing Claude Pro counted as consent to immediate performance of the service, and as acknowledgment that fully accessing the digital content during the withdrawal period would end the right. These terms belonged to the Claude Pro free trial offer shown on Anthropic's page for the webinar "Best Practices: Claude for Excel and Claude for PowerPoint."